**Push-to-talk mode in Claude's voice mode**

Push-to-talk mode is one of two ways to talk in voice mode, the spoken-conversation feature of the Claude apps. The user holds a button while speaking and releases it when done, which gives more control over when Claude listens. It is the better choice than the default hands-free mode, where Claude listens continuously, on busy streets, in crowded rooms, or when other people are talking nearby. It also helps when Claude has trouble distinguishing the user's voice from background sounds.